Halfway through writing up a custody matter, a second-year law student realizes that the other parent's surname sounds familiar. The clinic may have represented that person before. She would like to know whether the tool she is using can clear the problem so she can move on.

She is running `/legal-clinic:client-intake`, the client-intake skill in Anthropic's legal-clinic plugin from the claude-for-legal repository. The skill does not resolve conflicts of interest. It flags them for the supervising professor, under the instruction "Don't resolve the conflict — surface it."

At minimum, the check covers the opposing party's names, related parties, and positional conflicts, meaning a case that asks for something that would hurt another clinic client. The summary's conflict check lists the opposing and related parties and carries a flag reading either "clear" or "needs conflict check against clinic database." The question about the surname goes to her professor for review.